Dana runs a small bakery and has written four sentences that she wants an on-screen presenter to say word for word in a generated video. She hands the text to Claude, which is working with the QuickDesign skill from the quickdesign plugin in the anthropics/claude-plugins-community GitHub repository.

The skill's reference file `script-and-duration.md` covers this case. When the user supplies a script, meaning TTS-style narration text, and `--generate-audio` is on, Claude is told to put the script into the video prompt verbatim as quoted speech. The camera, lighting and framing context stays around the quote, so Dana's sentences sit inside a full scene description. If Dana had instead asked for a pure action clip with no spoken content, stripping the text would be fine, but the skill says to check first before doing so.